A car-rental company keeps its SPIRE key endpoint off the public internet, so its damage-report summarizer reaches the Claude API through signing keys registered directly with Anthropic. The on-call rotation includes a reminder to refresh those keys, and the team wants that reminder gone.

Their Workload Identity Federation issuer uses an inline JWKS (JSON Web Key Set), which must change whenever SPIRE rotates its JWT signing keys. The job can be automated in two parts.

First, configure a BundlePublisher plugin on SPIRE Server: `aws_s3`, `gcp_cloudstorage`, or `k8s_configmap`. Set `format = "jwks"`. On every rotation the plugin pushes the JWT signing keys to that external storage.

Second, take the published keys and update the federation issuer's inline keys through Anthropic's Admin API. The update should add new keys before workloads present them and drop superseded keys once their tokens expire, because leftover keys stay trusted indefinitely.